# Worked example: a final rule with two requirements

Suppose a lawyer runs `/regulatory-legal:policy-diff`, from the regulatory-legal plugin in Anthropic's claude-for-legal repository, on a final rule with two extracted requirements. Requirement 1 matches an indexed policy that addresses only part of it. Requirement 2 matches no policy.

The skill keeps its full per-requirement analysis for a final rule or NPRM (notice of proposed rulemaking) with at least one gap against the target policy. Requirement 1 meets that condition, so the detailed format applies.

For Requirement 1, Claude is instructed to read the matched policy and fill in this block:

```markdown
### Requirement [N]: [name]

**New rule requires:** [requirement]

**Our policy ([name], last updated [date]) says:**
> "[relevant excerpt]"

**Gap:** [None — policy already covers this | Partial — policy addresses X but not Y | Full — policy contradicts or doesn't address]

**Change needed:** [specific — "add a paragraph on X" not "update the policy"]

**Policy owner:** [from index]
```

The policy is quoted and identified by name and last-updated date, and the owner comes from the policy library index. Here the gap is Partial. Writing "update the policy" as the change needed would fall short of the skill's standard, while "add a paragraph on X" would meet it.

Requirement 2 has no policy to quote, so it is called out separately under "New policy needed". Three options are offered: drafting a new policy (the suggested owner being whoever owns the closest topic), adding a section to a related existing policy, or deciding that one-off compliance, as opposed to ongoing compliance, needs no policy.